**New to this. I'm streaming Claude's reply in TypeScript, but I also want the whole message and the token count at the end. Do I glue the pieces together myself?**

You don't need to. The stream object returned by `client.messages.stream()` in the Claude TypeScript SDK has a `finalMessage()` method that resolves to the complete message. Iterate the events for live handling, then await it. Token usage is on the result, for example `usage.output_tokens`.

```typescript
import Anthropic from "@anthropic-ai/sdk";

const client = new Anthropic();

const stream = client.messages.stream({
  model: "claude-opus-5-6",
  max_tokens: 64000,
  messages: [{ role: "user", content: "Hello" }],
});

for await (const event of stream) {
  // Process events...
}

const finalMessage = await stream.finalMessage();
console.log(`Tokens used: ${finalMessage.usage.output_tokens}`);
```